`ConversationManager` is an example class for multi-turn chat with the Anthropic Python SDK. It keeps a `messages` list. Its `send` method appends the user turn, passes the whole list to `client.messages.create`, then appends the assistant's text. Because the list is resent, `claude-opus-5-6` can recall a name given in an earlier turn.

```python
import anthropic

class ConversationManager:
    def __init__(self, client, model, system):
        self.client = client
        self.model = model
        self.system = system
        self.messages = []

    def send(self, user_message):
        self.messages.append({"role": "user", "content": user_message})
        response = self.client.messages.create(
            model=self.model,
            max_tokens=16000,
            system=self.system,
            messages=self.messages,
        )
        assistant_message = next(
            (b.text for b in response.content if b.type == "text"), ""
        )
        self.messages.append({"role": "assistant", "content": assistant_message})
        return assistant_message

conversation = ConversationManager(
    client=anthropic.Anthropic(),
    model="claude-opus-5-6",
    system="You are a helpful assistant.",
)
conversation.send("My name is Alice.")
conversation.send("What's my name?")  # Claude remembers "Alice"
```